The `TF_LOG_PROVIDER` environment variable controls request logging for the Anthropic Terraform provider. With the value `DEBUG`, each request and each response gets logged. This command sets it for one apply and sends the log to a file:

```bash
TF_LOG_PROVIDER=DEBUG terraform apply 2> provider.log
```

Secrets can still end up in `provider.log` despite the provider's redaction, so inspect the file before sharing it.